**Our agent sends the `interleaved-thinking-2025-05-14` beta so Claude can reason between tool calls. I assume we carry it over to adaptive thinking, or we lose that?**

You lose nothing by dropping it, and you should delete it from your betas as part of the migration. Interleaved thinking, meaning thinking between tool calls, comes with adaptive thinking (`thinking.type` set to `"adaptive"`) and needs no beta. In that mode it is always possible for Claude to think between one tool call and the next.

Your assumption comes from extended thinking, the `"enabled"` mode with `budget_tokens`. There, thinking between tool calls requires a beta and is limited to certain models. Once a request to a model such as Claude Sonnet 4.6 uses adaptive thinking, the beta is no longer needed.